**`PowerShell started no program` from a Bash hook**

`PowerShell started no program` tells you a Claude Code hook ran in PowerShell and its quoted `command` was printed rather than run. If the hook is a script written for Bash, install Git for Windows. If Git Bash is already installed somewhere Claude Code doesn't find it, set the `CLAUDE_CODE_GIT_BASH_PATH` variable instead. Either way, start a new session afterward.